An engineer testing AI models for a commercial claims team keeps seeing answers drift halfway through very long files, and wants to know what others found. Anthropic's case study on DXC Technology describes DXC's own testing, without naming the model versions compared. Commercial claims files can run hundreds of pages, and DXC found that Claude held context where other models, in the words of DXC executive Bill Pieroni, "just lost the thread." First-pass correctness on complex logic was "far better from the onset," without the retry loops that other models needed. Instruction adherence held on DXC's ten-case demo. Explanations came out ready for a compliance officer to sign off on without a translator, which Pieroni said the team found "truly differentiating and a unique moat." All four findings come from DXC's evaluations.